A coding-practice site lets an agent run shell commands and edit files while it helps each learner. The prototype runs all conversations inside one shared container, and files from one learner's exercise keep turning up in another's working directory. The developer is considering writing a scheduler that starts a pod per conversation.

Self-hosted Claude Managed Agents on Kubernetes already includes that piece. Its `cma-sandboxes` Helm chart runs a dispatcher and the sandbox pods in the namespace `cma`. The dispatcher polls the server for work and gives every session a sandbox pod of its own. Inside that pod, a worker runs the agent's shell and file tools.

The developer installs the server first, from the `cma-server` chart, and then the sandboxes chart from the top directory of the extracted release archive, with a values file for it:

```bash
helm install cma kubernetes/chart --namespace cma -f cma-values.yaml --wait
```